The twelve-month success criteria of the Model Context Protocol (MCP) Governance Working Group are dated by 2027 Q4, assuming charter approval in November 2026. One requires that a second "State of MCP Community" post has been published. Another requires that the onboarding and mentorship culture has produced at least 3 tier-promotion mentions citing the Working Group's work, where tiers are the levels of the MCP contributor ladder.